A manufacturer's maintenance-checklist plugin has failed the same way twice: the upload returned `registration_pending`, the developer sent the files again, and the error came back. Technicians need the skills working. In the Plugins API on Claude Platform, the error means files were stored but skill registration with claude.ai did not finish.

The `x-should-retry` header on the repeated upload's response decides the next move. With `true`, the server treats the failure as temporary: wait for `retry-after` and upload again. Every upload stores another version, so set your own limit. With `false`, stop and contact support with the `request_id`.

After stopping, there is a fallback if an earlier version worked. Setting `served_version_id` to that version serves it again, and the server registers its skills again. This pins the plugin, and pinning cannot be undone.